Which type does the second argument take? That question stalls a developer at a parking-garage payments firm who is writing a Go utility to gather every person with access to the company's Anthropic organization.

Claude Platform's Admin API handles organization management, and the Go SDK includes it in releases from August 26, 2026 on. The method that fetches members across all pages is `client.Beta.Organization.Users.ListAutoPaging(ctx, params)`. The `params` value is an `anthropic.BetaOrganizationUserListParams`, and its `Limit` field is set with `anthropic.Int`:

```go
users := client.Beta.Organization.Users.ListAutoPaging(ctx, anthropic.BetaOrganizationUserListParams{Limit: anthropic.Int(10)})
for users.Next() {
	user := users.Current() // ...
}
if err := users.Err(); err != nil { /* handle */ }
```

Other Admin API param types in Go are named on the same pattern, which helps when the utility grows to cover more resources.